The `Citations` property on a response `TextBlock` can be null in the Claude API C# SDK. It is null whenever that block cites nothing, so code must not assume a collection is present. Writing `text.Citations ?? []` substitutes an empty collection, and the `foreach` then runs zero times for a block without citations.

```csharp
foreach (var block in response.Content)
{
    if (!block.TryPickText(out var text)) continue;

    foreach (var citation in text.Citations ?? [])
    {
        if (citation.Value is CitationCharLocation c) Console.WriteLine(c.CitedText);
    }
}
```